The beta namespace of the Anthropic Python SDK is where on-demand compaction, which returns a conversation summary instead of a reply, is called:

```python
import anthropic

client = anthropic.Anthropic()
history = [{"role": "user", "content": "Help me plan a data model for a recipe app."}]

response = client.beta.messages.create(
    model="claude-opus-5-6",
    max_tokens=16000,
    betas=["compact-2026-09-04"],
    messages=history,
    compaction={"type": "summarize"},
)
print(f"Stop reason: {response.stop_reason}")
```

`betas` supplies the required beta header, and `compaction` asks for the summary. Because `max_tokens` caps the whole call, thinking included, it must leave room for a long summary. A completed call has the stop reason `"compaction"`.